**Q: I do my work in Claude Code. Do I use the Settings > Extensions install for ToolUniverse, and where are the technical details written up?**

The Settings > Extensions route is for the Claude Desktop App, where ToolUniverse installs as a desktop extension. For Claude Code, follow the ToolUniverse guide for Claude Code, which is the setup path meant for it. ToolUniverse is the integration that gives Claude a library of 600+ vetted scientific tools. For technical details of how the integration works, and for more on accessing it, read ToolUniverse's MCP Server Documentation.